**Q: I'm writing error handling for our script that updates workspace rate limits. Is there anything to catch beyond the usual HTTP errors?**

There is one endpoint-listed code. The Claude API's Set Workspace Rate Limits endpoint (`POST /v1/organizations/workspaces/{workspace_id}/rate_limits/{rate_limit_id}`) can return the error code `sandbox_egress_restricted` with HTTP status 403.

You find that code in the response body, as the value of `error.details.error_code`. When a call comes back with a 403, have your script read that field and check whether it equals `sandbox_egress_restricted`. Keep your handling for the general HTTP errors as well, because any method, this one included, can also return those.